An administrator at a logistics company has a Box client ID and client secret in hand and expects to store both in the Enterprise Admin Console for Claude Desktop on third-party inference. A colleague tells her the secret has to go on the laptops, which seems odd to her.

The colleague is right, for two reasons. Box's MCP server needs an OAuth client that a Box admin creates, and Box's token endpoint insists on that client's secret, so the secret can't be skipped. The Enterprise Admin Console, however, stores client secrets only for Google Desktop-app clients, and a Box client isn't one.

For Box, each device therefore supplies the secret through a helper script that prints `{"clientSecret": "…"}`. She enters the client ID in the console and puts the script's full path in the **Client secret helper script** field.